**Q: Our Richpanel AI agent quit partway through a customer conversation, and I can't tell what happened. Can Claude help me dig into it?**

The Richpanel AI connector for Claude covers this case. According to Richpanel's Claude marketplace listing, the connector lets you see why Richpanel's AI did what it did. For a given conversation it shows three things: every tool the AI called, what was approved or gated, and why the AI stopped. The last item addresses your question directly, since it gives the reason the agent halted. The tool calls and the record of approved or gated actions show what the agent did on that conversation.